**Q: Which Claude Tag commands work in a Slack Connect channel? Someone from our partner company tried to mute Claude and nothing happened.**

That result is correct. In a Slack Connect channel, meaning one your workspace shares with another company, people from the other company can use only `!help`. Your organization's members can send `@Claude` followed by any of five commands:

```
@Claude !help
@Claude !mute
@Claude !unmute
@Claude !restart
@Claude !fast
```

Other commands do nothing there. If the partner wants Claude muted or restarted, a member of your organization has to send `!mute` or `!restart`. The partner's people can still talk to Claude normally by mentioning `@Claude` or replying in a thread it's part of.